A setup script for a gardening-advice bot captures a new agent's ID, but the value arrives wrapped in quotation marks, so the developer strips them with extra shell commands. The `ant` CLI for the Claude API has a flag for this. `--raw-output`, or `-r` for short, prints string results without surrounding quotes, the way `jq -r` does.

Paired with `--transform`, which selects a field using a GJSON path, it yields a value ready for a shell variable:

```bash
AGENT_ID=$(ant beta:agents create \
  --name "My Agent" \
  --model '{id: claude-opus-5-6}' \
  --transform id --raw-output)
```

`AGENT_ID` now holds the bare ID of the agent, a beta resource. The flag is different from `--format raw`, which prints the response body's raw JSON bytes without auto-paginating.